Nobody on the team behind a ferry timetable assistant wants a location written into the code. Their servers define `AWS_DEFAULT_REGION` but not `AWS_REGION`, and the assistant is half Python, half Java.

For Claude in Amazon Bedrock (the `bedrock-mantle` endpoint), an SDK client takes the region passed at creation or the one in `AWS_REGION`. With neither present, the Python client falls back to `AWS_DEFAULT_REGION`, as every SDK does apart from Java.

The Java half works differently. The Java SDK looks at the environment only when the code calls `BedrockMantleBackend.fromEnv()`:

```java
AnthropicClient client = AnthropicOkHttpClient.builder()
    .backend(BedrockMantleBackend.fromEnv())
    .build();
```

That call resolves the region through the default AWS Region provider chain, which is the ordered list of places that AWS checks for a region. Those places include the AWS config file and EC2 instance metadata.